**My caching ceiling was built from real Claude usage and cost reports. Doesn't that already make it a measured result?**

The spend underneath it is measured, so you can quote the ceiling as a dollar range labeled `measured`. The saving itself has not happened yet. A savings ceiling estimates the most that a Claude API cost lever could save, and it is a planning number for ranking levers and choosing which to test.

Results come only from validation runs on your project's own workload: make one change, measure cost and quality against the baseline, then keep or revert. Anthropic's published figures are directional too and don't replace that step. Validation runs spend real API money, so get approval with the expected cost before starting.